An analyst generating monthly reports dislikes how Word's standard headings look and wants them black, bold and in Arial, while still being real headings.

With the `docx` JavaScript library, the fix is to override Word's built-in styles. The docx-js.md tutorial in the Resume Generator demo (Anthropic's claude-agent-sdk-demos repository) does this by defining entries in `paragraphStyles` whose IDs exactly match the built-in ones: "Title", "Heading1", "Heading2", "Heading3". Paragraphs then pick them up through `HeadingLevel` constants: `HEADING_1` uses "Heading1", `HEADING_2` uses "Heading2", and `TITLE` uses "Title".

```javascript
paragraphStyles: [
  { id: "Heading1", name: "Heading 1", basedOn: "Normal", next: "Normal", quickFormat: true,
    run: { size: 32, bold: true, color: "000000", font: "Arial" },
    paragraph: { spacing: { before: 240, after: 240 }, outlineLevel: 0 } }
]

new Paragraph({ heading: HeadingLevel.HEADING_1, children: [new TextRun("Heading 1")] })
```

The `id` has no space, although the `name` does.